**Q: Some odd files turned up next to my `installed_plugins.json`, with "set-aside" and "unreadable" and a date in their names. Where did they come from, and will they pile up forever?**

Claude Code wrote them as dated copies. It keeps such copies before it drops install records that no version of Claude Code can use, or before it rebuilds an `installed_plugins.json` (its record of installed plugins) that it can't read. The names follow these patterns:

```text
installed_plugins.set-aside.<date>.<hash>.json
installed_plugins.unreadable.<date>.<hash>.kept
```

They're stored under the plugins root, `~/.claude/plugins` unless you set `CLAUDE_CODE_PLUGIN_CACHE_DIR`. They won't accumulate indefinitely, because they age out on the `cleanupPeriodDays` schedule.